An intern on a coverage team sees a large orange box on a template slide that describes the content wanted there, and his instinct is to type the data straight into it. The pitch-deck skill in Anthropic's anthropics/financial-services repository tells Claude to handle such boxes differently. In Phase 3, template population, it says that colored instruction boxes "show WHAT to create, not HOW to format." The color and shape of the box are not a style to preserve.

The skill has Claude delete these boxes and create properly formatted content in their place. It also sets an order: Claude populates each section with the mapped content first, and then applies formatting to match the template style, following the reference file `formatting-standards.md`. The skill's later validation checklist confirms that no placeholder formatting was retained, meaning no large colored boxes with data dumped in.